The Teamtailor plugin for Claude, which works with recruitment data in Teamtailor, lists these tools among those for candidates and their applications:

```
create_candidate
get_candidate
list_candidates
add_candidate_to_job
add_candidate_comment
list_comments
add_tag
get_application
list_applications
```

The set covers candidate records, adding a candidate to a job, comments, tags and applications.